# Four mistaken assumptions about Managed Agents environments

Claude Managed Agents (beta) runs an agent's tools either in a cloud environment or in a self-hosted sandbox on your own infrastructure. Each assumption below sounds plausible and leads to a gap.

**"Anthropic hardens the sandbox wherever it runs."** Responsibility follows the location of the tools. In a cloud environment, Anthropic secures the sandbox. With a self-hosted one, you are responsible for its isolation and for its hardening.

**"Self-hosting shortens retention or changes compliance coverage."** It does neither. How long Managed Agents keeps session history, and what its compliance coverage is, stay the same across the two options.

**"Vault features carry over unchanged when we self-host."** An environment variable credential is a secret stored in a vault that sandbox code sees only as a placeholder. Self-hosted sandboxes cannot use this kind of credential, so a design that relies on it points toward a cloud environment.

**"The `allowed_hosts` list is the whole story of what an agent can reach right now."** In a cloud environment with `limited` networking, `allowed_hosts` (Java, PHP: `allowedHosts`; C#, Go: `AllowedHosts`) names the hosts open to sandbox code. Two things fall outside that reading:

- *Attached resources.* A GitHub repository, a file or a memory store that you attach remains available to the agent whatever the list says. Shortening the list does not take an attachment away.
- *Timing.* Removing a host may not affect work in progress, because a session that began earlier can hold on to the previous limits until it ends. The remedy is to stop those sessions and start new ones once the environment is tightened.